How does the text of a file get into a string field of a Claude API request without copying and pasting it? When the request is sent from a terminal with the `ant` CLI, the developer points to the file, and the tool fills the field with the file's contents. The reference that does this is written as `@path`.